If a customer's OAuth token leaks from your Claude Platform Linked billing (beta) app, order matters: unlink the customer, then link them again. Until an access token expires, any holder can bill that customer with it. Losing a refresh token is handled differently, by linking the customer again. To keep leaks from happening, put access tokens, refresh tokens and their expiry times in a secret store, and grant read access to the refreshing service alone.